`message_start` is the first event of a streamed reply from the Claude Messages API, and the reply's content is still empty at that point. Content blocks follow, each holding one kind of content, such as text. A block opens with `content_block_start` and closes with `content_block_stop`, and a text block's text arrives between them in one or more `content_block_delta` events. Any further block opens and closes the same way. Next, one or more `message_delta` events report details about the whole reply, such as the stop reason and the token count. `message_stop` ends the reply.